**Why an added Claude Tag channel manager has no manager rights**

A person can be added directly as a manager of a Slack channel in Claude Tag and still lack the role's rights, because the role depends on their access level. Only members on the **Custom roles** level get it. The fix is to move the member to that level on the Members page, or through a mapped group when an identity provider controls levels. Until then, the list that opens from **Add managers** on the channel's page flags the person as **Not in effect**.